# Briefing: environments and their work items in the Claude API beta

**Scope.** The Claude API beta has endpoints for environments and for the work items inside them. Some are general management calls, and three are handled by Anthropic's tooling for self-hosted sandbox environments.

**Managing the environment.** `POST /v1/environments` creates one with the configuration you specify. To change that configuration later, send `POST /v1/environments/{environment_id}`. For reading, `GET /v1/environments/{environment_id}` retrieves an environment by ID, and `GET /v1/environments` returns a list that supports pagination.

**Calls the worker makes for you.** The SDKs and CLI provide a pre-built environment worker that orchestrates sessions with self-hosted sandbox environments. It calls these endpoints automatically:

```
GET  /v1/environments/{environment_id}/work/poll
POST /v1/environments/{environment_id}/work/{work_id}/ack
POST /v1/environments/{environment_id}/work/{work_id}/heartbeat
```

In order, they are Poll for Work, Acknowledge Work and Record Heartbeat. They are documented for reference only, and developers do not need to invoke them directly.

**Inspecting and changing work items.**

- To see the work items in an environment, call `GET /v1/environments/{environment_id}/work`.
- For detailed information about one item, call `GET /v1/environments/{environment_id}/work/{work_id}`.
- To update an item's metadata, call `POST /v1/environments/{environment_id}/work/{work_id}`, which applies merge semantics.
- To end an item, call `POST /v1/environments/{environment_id}/work/{work_id}/stop`, which initiates a graceful or forced shutdown.